An event-ticketing company has a Ruby app and an older PHP storefront. Both should let Claude keep notes on venues from one conversation to the next, but the Ruby developer can't find a ready-made class for it.

None exists. The Claude memory tool, which stores Claude's files under `/memories` through a handler the application supplies, has no helper in the Ruby or Go SDKs, so their examples run the tool-use loop themselves. PHP takes another route and wraps the developer's handler closure in its generic `BetaRunnableTool`.

The Go, PHP and Ruby examples all keep data in a demonstration in-memory store so that they stay self-contained. Two changes are needed before shipping. The team must swap that store for its own storage, and it must add path validation that rejects anything outside `/memories`, because the demonstration stores skip the check that a production handler needs.